Users of a project-management copilot on Claude Sonnet 5.5 connect plugins mid-chat, and a connector sometimes re-lists its tools or changes a definition under the same name. The developer overwrites the top-level `tools` each time. Preserved thinking on the Claude API binds every `thinking` block to the tool set that produced it, so the edit breaks the reasoning.

The Claude API can define a tool inside a message, which requires the beta `inline-tools-2026-09-15`. It belongs to the mid-conversation system messages and tool changes feature.

Without `inline-tools-2026-09-15`, a same-name definition change or a re-listing connector has no natural append-only form, meaning a form that leaves content already sent untouched. In that case the developer measures the cost, chooses `"error"` (fail the request) or `"drop_block"` (lose the reasoning, keep serving) for production, and records the decision.